The owner of a small job shop has an old grinder with nothing logging its vibration or temperature. When it breaks down, he expects that any software help will be second-rate without readings to analyze.

The breakdown-diagnosis skill in Claude for Manufacturing does not treat his case as unusual. Its reference says that having no sensor data at all is very common, because most assets in most plants are not instrumented. Claude then proceeds on the other four evidence sources: free-text close-out notes from work orders, maintenance history, photos and the manufacturer's manual. It also says plainly that sensor evidence was unavailable. In the reference's words, "This is not a degraded run; it is the normal one."